`/vendor-check` is a command in Legal, the Claude marketplace plugin for in-house legal teams. It checks vendor agreement status. The listing presents it alongside the plugin's other commands, which include `/review-contract` for clause-by-clause contract review and `/triage-nda` for pre-screening non-disclosure agreements. All outputs of the plugin should be reviewed by licensed attorneys.